Last month a volunteer at a community theatre sent audition details to the wrong Telegram audience. Henrike, who owns the theatre's bot, now wants both the wording and the place a message is headed looked over before she signs off.

MakeBox Telegram Bot MCP, the Claude marketplace plugin made by MakeBox AI, includes a component for that step, called `telegram-publishing-specialist`. It assists with authorized Telegram bot content, and it reviews drafts and destinations ahead of an owner-approved publication. The review therefore covers the two things Henrike cares about: the draft itself and where it is going. The order matters as well, because the review comes before publication, and the publication is one that Henrike, as owner, approves.